**I clicked "Yes, and don't ask again" in Claude Code. Did I just change that for my whole team?**

No, the choice affects only you. Claude Code saves that rule to `.claude/settings.local.json`, one of two settings files that are personal; the other is `~/.claude/settings.json` in your home directory.

The general principle is that a rule's location sets its audience. Permission rules (which decide what Claude may run, read, and fetch) and hooks (things of yours that run at fixed points in Claude's loop) reach only you when they sit in either personal file. To share one with teammates, put it in the repo's `.claude/settings.json` and commit that file.